A home-renovation planner keeps long project chats going for weeks. Its developer wants to upgrade open chats to Claude Sonnet 5.6 midstream and wonders whether the reasoning done so far, such as working out material quantities, will survive.

It depends on which model produced the thinking blocks, the parts of a response that hold Claude's reasoning. Claude Sonnet 5.6 picks up reasoning only from these models:

* Claude Sonnet 5.5 or earlier
* Claude Opus 5.5 or earlier
* Claude Haiku 5.5 or earlier

A chat begun on Claude Sonnet 5 or Claude Haiku 5.5 therefore brings its reasoning along. Thinking from a model outside the list, such as Claude Opus 5.6, doesn't carry over: the API drops those blocks without billing for them. In both cases, the app should send the full history when it switches the model.